The RT (Request Tracker) MCP server, listed as a plugin in the Claude marketplace, has three tools for attachments:

```
get_ticket_attachments
get_attachment
save_attachment
```

They sit in the plugin's tool list alongside its tools for tickets, queues and users. Like the rest of the plugin, they are meant for a live RT (Request Tracker) instance that Claude is connected to via the REST2 API.